**`lookup_order` and why it may keep `always_allow`**

`lookup_order` is an example of a narrow custom tool for a Claude Managed Agents (beta) support agent: it takes an order ID and returns that order's status, items and delivery date. Your application runs it and keeps the API key for the order API, so the agent needs no credential and no `bash`. Custom tools default to `always_allow`, which passes every call to your application unchecked by the server. That default is acceptable for `lookup_order` under two conditions: the tool only reads, and the application checks each call, for instance by confirming the order belongs to the ticket's sender.